**What Anthropic released for API accounts on May 19, 2026**

On May 19, 2026, API accounts gained a way to have an agent's tools execute in an environment that they configure themselves. Anthropic released the capability as a public beta and marked its changelog entry "Beta." The product it applies to is Claude Managed Agents, and the feature is called self-hosted sandboxes for tool execution.